# Questions from a third-party plugin developer about anthropics/claude-plugins-official

**Where do I submit a plugin for Claude?**
At claude.ai/directory/manage. The README of the GitHub repository anthropics/claude-plugins-official says that all plugins are now submitted there, and the same address is used to manage a plugin.

**What happens if my plugin is accepted?**
Plugins accepted at claude.ai/directory/manage are served across Claude products.

**Can I open a pull request on the repository instead?**
No. The README tells third-party developers not to, since pull requests to the repository are not monitored.

**Why does the repository contain third-party plugins, then?**
The third-party plugins in its `/external_plugins` folder were added before submissions moved to claude.ai/directory/manage.

**Is everything in `/external_plugins` from outside Anthropic?**
It is not. The folder also holds Anthropic's channel plugins, which are Discord, fakechat, iMessage and Telegram.

**How does the repository say a plugin is laid out?**
Its README describes a standard structure inside the plugin's folder:

- `.claude-plugin/plugin.json`: plugin metadata, required
- `.mcp.json`: MCP server configuration, optional
- `commands/`: slash commands, optional
- `agents/`: agent definitions, optional
- `skills/`: skill definitions, optional
- `README.md`: documentation

**Does a plugin need commands, agents and skills all at once?**
No. Those three folders are each marked optional, as is `.mcp.json`. The one item marked as required in the standard structure is the metadata file `.claude-plugin/plugin.json`.